**Avoiding one dead end for every refused user**

Showing every user the same dead end when Claude declines a request is the outcome that Anthropic says applications on the Claude API can now avoid. The alternative it describes is to direct different kinds of refusal to the next step that is right for each one. An application can make that distinction because a refusal response carries a category and a human-readable explanation. Anthropic's Claude changelog, in the entry "Refusal responses now say why", names the field that holds them: `stop_details`.